Six nearly identical commands, each repeating two long flags, clutter the pre-deploy notes at a ceramics-kiln maker. The engineer wants one paste that checks who signed the software linking claude.ai to the cluster and how it was built.

The Claude Enterprise MCP tunnel verification does this with cosign 3 or later, in bash or zsh:

```bash
(
  set -- \
    --certificate-identity-regexp '^https://github\.com/anthropics/(mcp-gateway|tunnel)/\.github/workflows/publish\.yml@refs/heads/main$' \
    --certificate-oidc-issuer https://token.actions.githubusercontent.com
  for REF in \
    us-docker.pkg.dev/anthropic-public-registry/charts/tunnel@<chart-digest> \
    us-docker.pkg.dev/anthropic-public-registry/images/tunnel-gateway@<gateway-digest> \
    us-docker.pkg.dev/anthropic-public-registry/images/tunnel-client@<client-digest>
  do
    cosign verify "$@" "$REF" > /dev/null &&
      cosign verify-attestation --type slsaprovenance1 "$@" "$REF" > /dev/null &&
      echo "Verified $REF" || exit 1
  done
)
```

`set --` stores both flags once, and `"$@"` hands them to each call. For every reference, `cosign verify` checks the signature and `cosign verify-attestation` checks the provenance. `Verified` prints only when both succeed; a failure exits the subshell. The three digests come from the MCP tunnel releases page, and three `Verified` lines are required before deploying.